**Q: I installed the employment-legal plugin and want to plan our first overseas hire. I can just run the international-expansion skill as a slash command, right?**

No, that skill isn't meant to be called directly. In Anthropic's claude-for-legal GitHub repository, the employment-legal plugin's international-expansion skill sets this in its frontmatter:

```yaml
name: international-expansion
user-invocable: false
```

It is a reference skill, loaded by `/expansion-kickoff` and `/expansion-update`, so those two commands are how you reach it. It supplies an implementation-planning framework for international hiring: framing of the EOR (employer of record) vs. entity decision, cross-functional triggers for tax, finance and HR, structured briefing requests for outside counsel, and a persistent gap tracker. The skill assumes the expansion is already decided and is not a "should we expand?" framework.